A data engineer runs a Model Context Protocol (MCP) server whose tool executes slow warehouse queries. Analysts often press stop, yet the queries keep running. His code waits for a "please cancel" message that never comes.

On the Streamable HTTP transport, revision 2026-07-28, the signal is the disconnect itself. When a request's Server-Sent Events (SSE) response stream is closed, the server MUST treat that request as cancelled. Since every request has a response stream of its own, there is no doubt about which one the disconnect refers to. The `notifications/cancelled` message he was waiting for is used only on the stdio transport.

He therefore hooks into the stream's closing. At that point the server SHOULD halt work on the query as soon as practical, and it MUST NOT send any more messages for that request.